**I remember the Cookbook's RAG evaluation using Claude 3.5 Sonnet as judge. What does the actual API call look like?**

Claude 3.5 Sonnet judged the recorded run behind the published numbers, but the code in the Claude Cookbook guide "Retrieval augmented generation" calls Claude Sonnet 5.5 through the `anthropic` Python library:

```python
response = client.messages.create(
    model="claude-sonnet-5-5",
    max_tokens=1500,
    messages=[{"role": "user", "content": prompt}],
    stop_sequences=["</evaluation>"],
)
```

Here `prompt` is the grading prompt, sent as one user message, which asks for a reply wrapped in `<evaluation>` XML tags. The closing tag `</evaluation>` is passed in `stop_sequences`, so it serves as the point where the judge's reply ends, and `max_tokens` is 1500. Expect different absolute metric values from the recorded ones when you re-run on current models.